`anthropic-version` and `x-api-key` are the two request headers listed for the Compliance API's Download Code Artifact Content endpoint, `GET /v1/compliance/apps/code/artifacts/{artifact_id}/content`. Both hold strings. Only `x-api-key` is marked optional. The request below sends `anthropic-version` with the value `2026-10-21` and leaves out `x-api-key`, passing the key through `Authorization` as a Bearer token.

```bash
curl https://api.anthropic.com/v1/compliance/apps/code/artifacts/$ARTIFACT_ID/content \
    -H 'anthropic-version: 2026-10-21' \
    -H "Authorization: Bearer $ANTHROPIC_COMPLIANCE_API_KEY"
```